**`--plugin-dir` folders in interactive Claude Code sessions**

`--plugin-dir` can pass Claude Code a folder of plugins. In interactive sessions on v2.1.265 or later, adding a plugin to that folder or removing one applies right away. One condition stops the immediate update: if applying it would trigger a full re-read of the conversation, where the history is reprocessed rather than served from the prompt cache, Claude Code holds the change. It then shows a notice telling the user to run `/reload-plugins`.